**Header, pair diff and code scan**

The `anthropic-thinking-prefix-mismatch` header, a pair diff and a code scan each cover one part of tracing a preserved-thinking break on Claude API models such as Claude Opus 5.5. The header's `pattern` and `changed_validated` fields indicate where in the request to look, though the header is unpublished and may be absent. The pair diff compares two consecutive requests and shows what changed at that spot. The scan of the application's code identifies what wrote the edit. All three are used because no API response names a line of code.